`/managed-agents/webhook` is the route that delivers replies in the Slack × Claude Managed Agents quickstart (anthropics/claude-quickstarts). It receives the `session.status_idled` event once Claude has run to idle in a server-side Managed Agents session. The route then calls `sessions.retrieve`, reads the session's metadata, which holds `slack_channel` and `slack_thread_ts`, and posts the reply through Slack's `chat.postMessage`.